# Briefing: operation IDs in the Zoom Events API

An operation ID is the name attached to one method-and-path pair in Zoom's OpenAPI document. The partner-built Zoom plugin for Claude records these names in `skills/rest-api/references/events.md`, a file that mirrors the official Zoom API Hub OpenAPI document for Events. The names follow no single pattern, so they need to be copied exactly.

**The regular case.** All five Speakers operations use a lowercase verb followed by the noun. At `/zoom_events/events/{eventId}/speakers`, GET is `getSpeakers` and POST is `createSpeaker`. At `/zoom_events/events/{eventId}/speakers/{speakerId}`, GET is `getSpeaker`, PATCH is `updateSpeaker` and DELETE is `deleteSpeaker`. The name `getSessionJoinToken` is built the same way. It belongs to `GET /zoom_events/events/{eventId}/sessions/{sessionId}/join_token`, which returns a ticket session join token by Event ID and Session ID.

**The mixed case.** The Reports tag has seven GET operations, six of them beneath `/zoom_events/events/{eventId}/reports/`. Only `getCustomEventReport`, at `custom_reports/{customReportId}`, starts with "get". Four are capitalized names ending in "Report": `ChatTranscriptsReport` for `chat_transcripts`, `EventAttendanceReport` for `event_attendance`, `SessionAttendanceReport` for `sessions/{sessionId}/attendance`, and `EventRegistrationsReport` for `ticket_registration`. The `survey` path adds a suffix and is named `EventSurveyReportApi`.

**The outlier.** The registration report for a Video On-Demand (VOD) channel is unusual in two ways. Its ID is spelled `VodChannelReigistration`, and it is the only Reports operation scoped to a hub rather than an event:

```
GET /zoom_events/hubs/{hubId}/vod_channels/{channelId}/reports/registrations
```